Trailing-asterisk `subject_prefix` values behave dangerously in Anthropic federation rules for Google Cloud, the Workload Identity Federation (WIF) rules that let workloads trade Google-signed identity tokens for Claude API access. Google fills the token's `sub` claim with the service account's numeric unique ID, which is opaque and lacks any stable prefix. A prefix ending in `*` therefore does not select a meaningful group of accounts. It matches arbitrary service accounts across every Google Cloud project, and each of those could obtain a federated Anthropic token.